**Quarterly plan: reducing Claude spend in three phases**

Our team runs a test-generation agent and a weekly reporting job on the Claude Platform. The plan orders the work by risk to quality, using the picture of a cost-to-intelligence frontier, along which more intelligence costs more.

**Phase 1: reach the frontier.** Four levers lower spend while quality stays the same: prompt caching, token hygiene, a prompt audit against the model we run, and batch processing. The weekly report moves to batch for its 50% discount, since it can wait up to 24 hours. The interactive agent cannot accept that latency and stays out.

**Phase 2: move along the frontier.** The remaining levers exchange cost for intelligence: model choice, effort, output caps and session budgets, an elapsed-time clock, and multimodel architectures. The platform lets us choose model, effort level and architecture for each request, so every job gets its own setting. Our first candidate is the test-generation agent, because a verifier already checks its output. Each task will run at `low` effort, and only the failures will be repeated at `high`. Anthropic's internal tests put this at about 40% below the cost of running everything at `high`, with the same pass rate. That figure is directional, and we will record our own.

**Phase 3: cap the outliers.** A few agent runs each month cost far more than the rest. For those we set a Claude Managed Agents session budget.

**Running throughout.** A workspace spend limit goes in on day one. It is the backstop for both kinds of lever, so it covers Phase 1 changes as well as Phase 2 experiments.